In Anthropic's Compliance API, the Activity Feed is the record of who did what in an organization and when. Two numbers describe its timing. Retention is 6 years, and a newly occurring event becomes queryable within 1 minute. The 6-year window starts no earlier than the moment the Compliance API was first enabled for the organization, apart from Access Transparency events in enrolled organizations. An organization that enabled the API two years ago therefore generally holds two years of history.